**Translation prompts for Claude**

Translation between two specific languages calls for a prompt that names both of them, so that Claude has neither side to infer. Anthropic's example instruction is:

```
Translate the user's message from German to Korean. Respond with only the translation.
```

Its first sentence gives German as the input language and Korean as the output language. The second sentence asks Claude to return the translated text and nothing more.